Changing versions of most Anthropic-provided tools on the Claude API means editing the date in `type`, but for one server tool it means editing the `anthropic-beta` header. The choice is among `mcp-client-2025-11-20`, `mcp-client-2026-09-15` and `mcp-client-2026-11-21`, limited to what your platform accepts. Meanwhile the `type` stays the undated `mcp_toolset`, which declares the MCP connector.